A single `catch` wraps everything in a tutoring app's agent listener. It retries a mistyped session ID endlessly, and the developer fears that a stricter version would die on an ordinary stream timeout.

The TypeScript reference custom tool loop for Claude Managed Agents (`@anthropic-ai/sdk` 1.19.0 or later, beta namespace) uses two handlers. Any failure while reading an open stream leads to a reconnect, because some runtimes raise their own error when a stream times out. Failures while connecting are filtered:

```typescript
} catch (error) {
  if (!(error instanceof Anthropic.APIError)) throw error;
  const status = error.status ?? 500;
  if (status < 500 && ![408, 409, 429].includes(status)) throw error;
} finally {
  stream?.controller.abort();
}
await sleep(1000);
```

Only an `Anthropic.APIError` with status 408, 409, 429, 5xx or no status is retried; everything else is thrown. The `finally` block aborts the old stream, and `sleep`, which is `setTimeout` from `node:timers/promises`, waits 1 second before the next attempt.